# Design note: who controls the next turn in `query()` and in the removed V2 sessions

The TypeScript Agent SDK has had two shapes for multi-turn conversations. One is `query()`, known as V1. The other was the experimental V2 session API, available through 0.2.x and removed in 0.3.142. They differ in where the decision to send the next message lives.

With `query()`, a basic prompt is simple, but adding turns means restructuring around an input generator passed as `prompt`. The generator yields complete user message objects, and the code must coordinate when each one goes out:

```typescript
import { query } from "@anthropic-ai/claude-agent-sdk";

async function* createInputStream() {
  yield {
    type: "user",
    session_id: "",
    message: { role: "user", content: [{ type: "text", text: "What is 5 + 3?" }] },
    parent_tool_use_id: null
  };
  // Must coordinate when to yield next message
  yield {
    type: "user",
    session_id: "",
    message: { role: "user", content: [{ type: "text", text: "Multiply by 2" }] },
    parent_tool_use_id: null
  };
}

const q = query({
  prompt: createInputStream(),
  options: { model: "claude-opus-4-7" }
});
```

V2 did away with async generators and yield coordination. There was no generator state to manage across turns, because each turn was its own cycle of two calls: `send()` dispatched the message and `stream()` streamed the response back. That split left a natural gap for logic between turns, such as processing one response before composing the follow-up.

Continuity came from the session itself, which persisted context across exchanges. On a V2 session using `claude-opus-4-7`, the code sent "What is 5 + 3?", iterated `stream()`, then sent "Multiply that by 2" on the same session and iterated again, with Claude remembering the first turn.

Since V2 is unsupported, multi-turn code on 0.3.142 uses the `query()` shape.